Page 1 of the Problem Ideation Document, the deliverable of the Intuition Pumps skill in Anthropic's bio-research plugin, is titled Core Idea and holds six items. They are a concise Title, The Question (the biological question being asked), The Approach (how it will be answered), What's Novel (the unique angle), Why It Matters, and the Intuition Pump(s) Used. An intuition pump is one of the skill's systematic ideation prompts, so the last item records which prompt produced the idea.